Most calls from a museum audio guide scriptwriter should run in the US, but a bulk backfill job may run anywhere. The developer has wrapped the SDK in a function that injects the location whenever a caller forgets it.

The Claude API has a workspace setting that replaces the wrapper. `default_inference_geo` is the fallback geography for model inference when a request omits the `inference_geo` parameter. It must be one of the geos in the workspace's `allowed_inference_geos` list, and a request can override it with any other allowed geo.

Here, the workspace allows both `"us"` and `"global"` and sets the default to `"us"`. Ordinary calls send nothing extra. The backfill job passes `inference_geo="global"`, which requires a Claude 4.6 or later model such as `claude-sonnet-4-6`. Had only `"us"` been allowed, that override would return a 400 error. Claude Models on Google Cloud (Anthropic managed) fixes the default at `"global"`.